**Which senders Claude turns away in a Grid-shared Slack channel**

Three situations lead Claude to refuse a person in a Slack channel shared across Enterprise Grid workspaces. In one, the workspace Slack lists on their account, called their home workspace, is paired with some other Claude organization. The remaining two both involve a person who belongs to none of the workspaces paired to your organization: either a second Claude organization is paired to a workspace somewhere in the Grid, or Slack reports no home workspace for that person. In each case Claude Tag shows them the notice "Claude can't work with you in this conversation".